Computer use on the Claude Platform became eligible for HIPAA-regulated workloads when it reached general availability. The eligibility applies under Anthropic's BAA (business associate agreement). Computer use is the capability that lets an agent operate software from a screenshot by clicking, typing, and scrolling, and Anthropic listed HIPAA eligibility among its new features along with several actions per turn.